**`render_short.py` in the morning-plant-pulse skill**

`scripts/render_short.py` is the script that renders the short Operations page in morning-plant-pulse, a skill in the Claude for Manufacturing plugin. The short-page step is loaded at step 3.4 of the skill. The script works from the compute engine's output in the same run. The skill's instruction to Claude divides the work plainly: Claude runs the script and reports the result, and it does not write the page itself.